# AWS Console, Claude Console, or Admin API: where each task lives on Claude Platform on AWS

Administration of Claude Platform on AWS is spread across three tools. The task determines which one to open.

**Create, rename, or archive a workspace.** All three tools work. Use the **Workspaces** page in the AWS Console, the **Workspaces** page in the Claude Console if you signed in with the Admin role, or the Admin API workspace endpoints. Those endpoints need no `anthropic-workspace-id` header: create and list act on the organization, and get, update, and archive read the workspace ID from the URL path.

**Manage API keys.** Go to **Claude Platform on AWS → API keys** in the AWS Console. The Claude Console has no API keys page for these organizations.

**Control who has access.** AWS IAM does this, and the Claude Console Members page is unavailable.

**Check Claude Code usage.** Open **Usage** in the Claude Console, because the Claude Code page isn't offered.

**Perform an Admin-role task in the Claude Console.** These tasks need that role:

- Requesting higher rate limits.
- Setting monthly spend limits for the organization and its workspaces.
- Opening the **Compliance** page, which turns on the Compliance API.
- Using the **HIPAA compliance** card on the Data retention page, for organizations with an active private offer.
- Registering AWS KMS keys in **Encryption keys**, a part of the Data retention page (`platform.claude.com/data-controls/retention`) that shows while **Organization** is selected in the dropdown at the top.

After a key is registered, attach it to a workspace by selecting that workspace in the same dropdown and picking the key under **Encryption key**.